**Our click-through has been sliding for a while and I honestly can't tell why. Does the Campaign Monitor plugin for Claude just hand back numbers, or can it help with the reason?**

It goes beyond numbers. The Campaign Monitor plugin for Claude compares your campaigns over time and explains the pattern it finds. The explanation draws on three things about each campaign: the subject lines, the send dates and the content. The example prompt on its Claude marketplace listing matches your situation closely: "Click through has been dropping. What's driving it?" Ask that once Campaign Monitor is connected and you get a comparison across campaigns with an account of what changed.